Insufficient logging and monitoring, use of components with known vulnerabilities, CSRF (cross-site request forgery), security misconfiguration, broken access control, XXE (XML External Entities), sensitive data exposure, broken authentication, XSS (cross-site scripting) and SQL injection make up ten vulnerability classes that Claude can be asked to check in a pull request. They form the "OWASP Top 10 Analysis" list in the prompt of the Security-Focused PR Reviews workflow, found in the Claude Code Action solutions guide (`docs/solutions.md`).